**Q: I disconnected an app from Claude and logged out of Claude, so I'm fully out of that app now, correct? I had signed up for it with my Claude account.**

Not yet. With Sign in with Claude (beta), these actions are independent:

- **Disconnecting** stops Claude from using the app. It neither unlinks the app nor deletes your account with it. Unlinking, the step that stops an app from checking your Claude details again, is done separately.
- **Logging out of Claude** leaves your session in the app open, so log out in the app itself.
- **Deleting your account with the app** works however that app decides, so contact its team. Your Claude account isn't affected.